A simple value is the kind that most Claude for Government Config settings have. Its value is replaced at each level of the chain that runs from the Anthropic default down to organization group settings, and the most specific level that set it wins. Lists of values such as network hosts also follow this rule: a list saved at a lower level replaces the list above it instead of adding to it.